A platform engineer has cloned an issue-driven coding agent and received a brand-new AWS account. Before creating any cloud resources, she wants to know what to prepare.

The new-fork checklist in LEARNINGS.md, from Anthropic's archived riv2025-long-horizon-coding-agent-demo, gives four steps. She runs `unset AWS_REGION` or verifies that it is her target region, since a stray shell value once sent CDK, the infrastructure tool, to the wrong region. She deletes the lock file, whose URLs pointed at an internal npm registry, and regenerates it. She also bootstraps CDK, which the first deploy requires:

```bash
unset AWS_REGION
rm infrastructure/package-lock.json
cd infrastructure && npm install
cdk bootstrap aws://<ACCOUNT_ID>/<REGION>
```

`<ACCOUNT_ID>` is her 12-digit account number and `<REGION>` her target region. Last, she sets `AGENT_RUNTIME_ID`, `EXECUTION_ROLE_ARN`, `VPC_ID` and `GITHUB_REPO` in the Makefile or a `Makefile.local` file, because the Makefile defaults belong to the original deployment.